An organization's trust in an external OIDC identity provider for the RFC 7523 jwt-bearer grant is stored in the Claude API as a registered record of that identity provider, or IdP. One condition goes with the record: the `iss` claim of the JWT and the stored `issuer_url` must be identical. This record is called a federation issuer, and the beta Get Federation Issuer endpoint returns it as a `BetaFederationIssuer` object.